**Briefing: what the `/oc-status` run summary reports**

*Subject.* `/oc-status` belongs to the litigation-legal plugin in Anthropic's claude-for-legal repository and drafts status-request emails to outside counsel (OC). It can be invoked ad hoc at any time as `/oc-status`, and `/oc-status --slug=foo` limits the request to a single matter, identified by its slug (short name).

*Location.* After it has processed all matters, the skill writes its summary to `~/.claude/plugins/config/claude-for-legal/litigation-legal/oc-status/[YYYY-MM-DD]/_summary.md`.

*Headline figures.* The template opens with three lines:

```markdown
**Matters processed:** [N]
**Drafts created:** [N]
**Gmail drafts:** [created / skipped — reason]
```

*Matters included.* The "Drafted for" table has four columns: matter, OC lead, last-updated date and reason for inclusion. The reason is one of stale, upcoming deadline, `--all` or `--slug`. The last two refer to flags: `--all` drafts for every active matter regardless of recency, and `--slug` names one matter.

*Matters left out.* The "Skipped" table pairs each matter with a reason. The template shows two: a recent update, with the date last touched, and no OC email in the log, which the user fixes with `/matter-update [slug]`.

*Gaps in the log.* The Anomalies section has two lists. One names matters that have no outside counsel assigned, and any of those rated high or critical risk are flagged. The other names matters that do have outside counsel but lack an email address in the log.